A deployment script for a music-lesson scheduling product saves its storage settings, sleeps for a fixed time, and then assumes all is well. The company is setting up Enterprise Frontier Safeguards (EFS) on Google Cloud, a beta feature (Preview) that keeps retained Claude prompts and responses in its own bucket.

A timer reveals nothing about the outcome. Once the data controls (the saved bucket and key settings) are stored, Anthropic checks every bucket and key, which usually takes about half an hour, and a check can fail. Read the settings back with the Python SDK, signed in with admin access:

```python
import anthropic

project_number = "123456789012"

client = anthropic.Anthropic()

controls = client.beta.organization.providers.google.projects.data_controls.retrieve(
    project_number
)

print(controls)
```

Repeat until each bucket and key shows the status `active`. When a check fails, the response names the problem; correct it and save the settings a second time.